**Timeline of a Configuration Interaction Audit run**

The Configuration Interaction Audit is stage 3 of the attack-surface-analysis pipeline in the Claude Security plugin for Claude Code. The points below mark where it starts, stops for input and ends.

**Earlier in the pipeline.** Stage 1 covers what the default configuration reaches. Stage 3 turns to the interaction of non-default option combinations.

**During analysis.** Claude pauses for the user if the security-relevant set, or one guard, is too large to enumerate exhaustively, and asks which mechanisms come first. The basis is exposure, and alphabetical order is ruled out.

**The moment a combination looks exploitable in deployed software.** Claude flags it at once and handles the details as sensitive. Coordinated disclosure and every other kind of reporting belong to the user, as do contacting upstream, filing a report and publishing externally.

**Before reporting a possible escape hatch.** An undocumented joint effect in test, migration or recovery modes might be intended, so Claude asks first.

**Measurement.** Results are given as numbers instead of adjectives. They cover the options inventoried and the security-relevant subset, the enforcement points (locations where checks execute) analyzed out of those found, the interaction-map connections, pairs and triples analyzed, the known combinations recorded as covered, and the findings per class and consequence with each minimal-set size.

**Close.** Claude writes `findings/` and `inventory.md` to local disk only, following the layout in SKILL.md. A stand-alone report is the final message. As the last stage, the audit writes no handoff, and this report ends the pipeline. The completion checklist requires that no network access occurred.

**A later run.** Once the user has applied an opt-in gate from stage 1, the option it adds is a dependency for a later run of the audit to validate.